In the response to Amazon Bedrock's model check, `allowed_modes` lists the retention modes that a model permits. You get it from the request "Check a model's effective mode and allowed modes" in AWS's data retention guide, which exists only on the `bedrock-mantle` endpoint. For zero data retention (ZDR), look for `none` among the values: its presence means the account can use that model with ZDR. Run the check for each model you use except Claude Fable, which goes to your Anthropic account team instead.